# Decision guide: what to put in `url` for a Claude Desktop preview

In the Code tab of Claude Desktop, each entry in `.claude/launch.json` describes a server that the preview can open. The optional `url` field sets the address that opens. These questions settle whether to set it and how.

**Does `http://localhost:<port>` reach the app?** If it does, leave `url` out, because that address is the default. Set the field when the server requires local HTTPS, when the app lives on a `*.localhost` subdomain, or when sign-in happens through a redirect. Pairing `"port": 8443` with `"url": "https://localhost:8443"` is the local HTTPS case.

**Is the address a localhost address?** The category covers `localhost`, any `*.localhost` subdomain, `127.0.0.1` and `::1`. Such addresses open directly, exactly as the default does. For security, write only the server's origin, with no path or query, and use the same port as the entry's `port`. Breaking one of these rules produces a configuration error that names the url and shows the fix.

**Is it any other address?** Paths are allowed there. In exchange, the address goes through the same site approval as a new site that Claude opens in the preview, and organization policies that restrict external sites in the preview still apply.

**Is the server already running under your control?** Give the entry a `url` and no command. Claude attaches the preview to that server and does not start one:

```json
{
  "version": "0.0.1",
  "configurations": [
    {
      "name": "my-app",
      "url": "https://app.localhost:3000"
    }
  ]
}
```

Two rules hold whichever branch applies. The scheme must be `http` or `https`, and the address must not contain a username or password.